Which multi-factor test governs a trademark confusion question depends on the circuit: du Pont, Polaroid, Sleekcraft or another. The case citations and selection logic for these tests sit in the `clearance` skill. Once the applicable test is chosen and cited, Claude goes through it factor by factor, marking what favors each side without concluding. These instructions belong to the trademark mode of `infringement-triage`, a skill in Anthropic's claude-for-legal ip-legal plugin.